The legal-clinic plugin, a law school clinic plugin in Anthropic's claude-for-legal GitHub repository, maintains three kinds of records. The clinic profile holds practice areas, the supervision model and house templates. Per-case files hold intake, deadlines, a comms log and handoff memos. A supervisor review queue is the third. The plugin's cold-start-interview skill has Claude explain these to the supervising attorney during orientation, after the attorney picks quick or full setup.